`--include-hook-events` adds hook lifecycle events to the output stream of the Claude Code CLI. It requires `--output-format stream-json`, as in this print-mode command:

```bash
claude -p --output-format stream-json --verbose --include-hook-events "query"
```

Two hook events are exceptions in that they need no flag at all: `SessionStart` and `Setup` events are always included in the stream.